**Q: "The address is too long" under Issuer URL in Claude Tag. What's the limit?**

It's 256 characters. In the **Connect an authorization server** dialog on Claude Tag's **Federated agent access** page, the **Issuer URL** field accepts at most 256 characters, and the **Token endpoint** field has the same limit. The full message under the issuer field reads "The address is too long. Issuer URLs have at most 256 characters."

Check what ended up in the field. It should hold only the issuer identifier your authorization server uses, something like `https://auth.example.com`, and not a longer value pasted by mistake.